**I admin one Claude organization under a parent. Why can't my API key read sign-in events?**

*I assumed any key I create sees everything that affects my users.*

A key scoped to one organization doesn't. Under centralized management, in beta on Enterprise plans, sign-ins and other parent-level events, such as changes to Require SSO, can be read only with a key that works across every organization under the parent.

As a child organization admin, you can still create keys scoped to your own organization. You can't create a key that works across every organization, and you can't turn one back on once it's disabled. Parent owners and admins create and manage those keys on the API keys page at admin.claude.com.